Canary Data is a plugin listed on the Claude marketplace for investment research. According to its listing, the plugin lets users generate new investment ideas and perform in-depth analysis of any publicly traded business, with the work done inside Claude. The listing says this analysis draws on proprietary Canary datasets, intelligence and synthesis.